A replay of a message thread (beta, Claude Messages API) opens a brand-new server-stored conversation from your own transcript. The call is identical to the one that sent the first turn: system prompt, all earlier messages plus the new ones, and a `create` thread. Afterwards, continue from the `id` of the reply it returns, except when that reply has `stop_reason == "refusal"`. In Python, with `history` as your saved transcript:

```python
reply = client.beta.messages.create(
    model="claude-opus-5-6", max_tokens=16000, cache_control={"type": "ephemeral"},
    system=SYSTEM,
    messages=history + new_messages,
    thread={"type": "create"},
    betas=["message-threads-2026-08-12"],
)
```